`anthropic_beta_claude_tag_slack_workspaces` is a data source in the Anthropic Terraform provider, which is public beta pre-release software installed from the address `anthropics/anthropic`. It reads the Slack workspaces that have been set up in Claude Tag and exposes them through a read-only list attribute called `items`. None of its four arguments is required: `betas`, `include_inherited`, `max_items` and `slack_workspace_id` can each be left out, so an empty block is valid.

```hcl
data "anthropic_beta_claude_tag_slack_workspaces" "all" {}
```